**The agent token `sub` claim after an upgrade**

The `sub` claim of agent tokens has a different format once self-hosted Claude Managed Agents is upgraded from 0.17.0 or earlier. A service of yours that verifies these tokens may have a deny rule written for the old format, and that rule silently stops applying. Match on the `agent_id` claim instead. If the service trusts several issuers, have it match on `iss` as well.